# How the employment-legal setup interview ends

Anthropic's claude-for-legal repository on GitHub includes the employment-legal plugin, which supports in-house employment law work such as hiring review, termination review and policy drafting. Its first-run skill, `cold-start-interview`, asks about the states and countries where a company has employees, reads seed documents such as the handbook, and writes the answers into a practice profile: the configuration that records the company's jurisdictions, review triggers and escalation rules.

The skill's instructions script two closing messages for Claude to deliver once that profile has been written.

The first message is about location and control. Claude is told to give the path of the configuration:

```
~/.claude/plugins/config/claude-for-legal/employment-legal/CLAUDE.md
```

It describes this as "a plain text file you can read and edit directly" and adds, "Anything you answered can be changed." No interview answer is presented as final.

The second message carries the heading "Your practice profile learns." Its point is that the profile gets better as the plugins are used. When the output of a skill feels off, the note says, that is usually a position to tune, and the output will tell the user which position it is. An unsatisfying result is therefore treated as a pointer to one entry in the profile.

The note finishes with a claim about time, in the plugin's own words: "Ten minutes of setup gets you a working profile. A month of use gets you one that reads like you wrote it yourself." The two sentences separate what the interview produces, a usable starting point, from what accumulates through later adjustment.